A developer who wants Claude's unsummarized reasoning cannot get it by changing a request setting in the Claude API. Such a need is rare, and it is handled by writing to Anthropic's sales team at sales@anthropic.com. Trying each option of the thinking `display` setting does not help, since every one of them leaves the raw thinking, the full reasoning Claude does ahead of its answer, out of the response.